**Is it reckless to leave our engineers uncapped in Claude Enterprise? And once individual limits are in place, what should I be watching?**

Higher or even uncapped individual limits are reasonable for power users such as engineers, data scientists, and researchers, as long as you offset that by making sure they pick the right Claude model for each task. For monitoring, look at Time at limit on the Usage page once a month; it shows how often members are reaching their limits. Pay attention to the other end too. Users who consume very little may not be activated yet.